# Worked example: billing three mixed-TTL requests on the Claude API

Consider a Claude Messages API prompt with three explicit prompt caching breakpoints. The token counts are illustrative:

- Token 10,000: `"cache_control": {"type": "ephemeral", "ttl": "1h"}`
- Token 14,000: `"cache_control": {"type": "ephemeral", "ttl": "1h"}`
- Token 20,000: `"cache_control": {"type": "ephemeral"}`, the default 5-minute TTL

This layout is valid because both 1-hour breakpoints precede the 5-minute one. The API requires longer-lived entries ahead of shorter-lived ones.

Billing uses three token positions. `C` is the final `cache_control` block, here always 20,000. `A` is where the last cache hit falls, or 0 without a hit. `B` is the last 1-hour block beyond `A`, and it collapses onto `A` if none lies beyond it. Reads are billed for `A`, 1-hour writes for `(B - A)`, and 5-minute writes for `(C - B)`.

| Request | A | B | C | Read | 1-hour write | 5-minute write |
|---|---|---|---|---|---|---|
| Only the first 1-hour breakpoint hits | 10,000 | 14,000 | 20,000 | 10,000 | 4,000 | 6,000 |
| No breakpoint hits | 0 | 14,000 | 20,000 | 0 | 14,000 | 6,000 |
| The 1-hour breakpoints miss, the final 5-minute one hits | 20,000 | 20,000 | 20,000 | 20,000 | 0 | 0 |

In the first row, `B` and `C` exceed `A`, which always means those breakpoints missed. With a cold cache, as in the second row, `A` is zero: everything up to `B` is a 1-hour write, and the stretch from `B` to `C` is a 5-minute write.

The third row bills no writes despite the earlier misses. The last hit sits at the end of the cached prefix, no 1-hour block follows it, and all three positions coincide, so the entire prefix is a cache read.